Oluwaseun is adding a "New topic" button to a tutoring app built on the Claude Agent SDK. Pressing it should give the student a blank slate, so yesterday's algebra doesn't color today's essay questions. He worries that wiping the slate will destroy the algebra discussion, which students sometimes want back.

The `/clear` command meets both needs. Sent as a prompt in the session, it resets the conversation to an empty context, and later prompts start with no earlier history. The old conversation is not deleted and stays on disk. To reopen it, the app passes that conversation's session ID to the `resume` option, so Oluwaseun should store the ID for a "Go back" link.

The command is useful in streaming input mode, where multiple prompts share one connection. For one-shot calls, a fresh `query()` already starts empty.